The error message seemed to offer an easy way out. A developer of a code review bot on Claude Managed Agents (beta, header `managed-agents-2026-04-01`) saw a Claude API call rejected from a cloud sandbox with `limited` networking, and the text ended by suggesting a sandbox with full or unrestricted network access. He was about to change the environment's networking mode to `unrestricted`.

That change is the wrong fix for Claude API sandbox-restriction errors, even when the message itself suggests it. With `unrestricted` networking, anything in the sandbox can leave it, and for this bot the sandbox holds the code under review. The right step is to keep `limited` networking and move the rejected Claude API calls out of the sandbox, so they are sent from code that runs elsewhere.